**An async job finished ages ago. Its result is fair game for `clear_tool_uses_20250919` now, correct?**

No, not if you answered that call with `status: "running"`. Async tools on the Claude API let you answer a tool call that way, and the tool result clearing strategy then exempts it. The strategy never clears such a call, and it never clears any of that call's results, even after the call has ended. The call also isn't counted for `keep` or for a `trigger` expressed in `tool_uses`. Its tokens stay in the prompt, so account for them when you plan context use. This applies to context editing, which is in beta under the `context-management-2025-06-27` header.